A smart report, which is an analysis of how a team on a Claude Enterprise plan uses Claude, begins with someone choosing what it covers. The people who make that choice are a Primary Owner, an Owner, an Admin, or a person whose custom role includes analytics view access. Claude's analysis then works within the scope that this person selected.